Duplicate cards keep appearing on the task board of a film-production scheduling app whenever its agent stops to wait for a producer. The developer's workaround ignores any notice for a session seen in the last ten minutes, which also swallows real second pauses.

Claude Managed Agents webhooks provide an exact key for this. The top-level `id`, which is also the `webhook-id` header, is per event and not per delivery. Every retry carries it unchanged, so a handler should deduplicate on it. Keying on the session is too coarse, because one session can go idle more than once.

In Python with Flask, after `client.beta.webhooks.unwrap()` returns `event`:

```python
if event.id in seen_event_ids:
    return "", 204
seen_event_ids.add(event.id)

if event.data.type == "session.status_idled":
    session = client.beta.sessions.retrieve(event.data.session_id)
    create_card(session)
return "", 204
```

`seen_event_ids` and `create_card` belong to the app. The repeat still receives a `204`, since any 2xx status acknowledges a delivery.